Before launch, a team behind a sermon-outline helper wants a fake server response to test how the app behaves when a congregation's Claude organization can't be charged. They need the real shape.

On `/v1/messages`, a refusal under Claude Platform OAuth linked billing (beta) looks like this:

```json
{
  "type": "error",
  "error": {
    "type": "billing_error",
    "message": "...",
    "details": {
      "error_code": "linked_organization_spend_limit_reached"
    }
  }
}
```

The specific code lives in `error.details.error_code`, beneath the broader `error.type`.

One fixture isn't enough. The linked billing `401` and `503` errors have no error code, so a handler that always reaches for `error_code` has nothing to read. Add test cases for those two statuses, and make the handler match them on the HTTP status and `error.type`.